**Telling Claude what it can call**

Dmitri runs an outdoor tour company and has a working function that fetches the weather. He mentions it in a sentence of his prompt, but he wants a structured way to tell Claude that the function exists and which input it takes.

The Claude API has the `tools` array for this, passed to `client.messages.create`. It tells Claude which tools are available. Each entry has a `name`, a `description` and an `input_schema`, which is a JSON schema for the inputs. In the Anthropic Python SDK:

```python
tools = [
    {
        "name": "get_weather",
        "description": "Get the current weather for a city.",
        "input_schema": {
            "type": "object",
            "properties": {
                "city": {
                    "type": "string",
                    "description": "The city to get weather for",
                }
            },
            "required": ["city"],
        },
    }
]
```

He passes it as `tools=tools`. Claude can then request `get_weather`, and his own code runs the function.